One of the more common cost surprises in supplier quoting, and an unpleasant one, is pricing the wrong submission level of the automotive production-part approval package. The gap between levels is large: a warrant satisfies level 1, whereas level 3 demands dimensional results, material and performance test results, process flow, PFMEA and control plan as a full package. This warning about PPAP, summed up as "PPAP level is not a detail," comes from the supplier-quote-request skill of the Claude for Manufacturing plugin.